Having published his CI bridge to a marketplace he runs himself, freelance developer Anton assumes he can finally drop the long warning-style flag he used while building it. He can't yet. His bridge is a Claude Code channel, an MCP server that pushes events such as webhooks into a Claude Code session, and channels are checked against an approved allowlist.

By default that allowlist consists of the channel plugins in `claude-plugins-official`. A channel published to one's own marketplace is not on it, so Anton's plugin still needs `--dangerously-load-development-channels` to run. The exception is an organization whose admin includes the plugin in its own `allowedChannelPlugins` list, which replaces the default Anthropic allowlist. Channels remain in research preview, and Team and Enterprise organizations have to enable them explicitly.